**I'm new to Zoom's iOS Meeting SDK and setting up my project. A colleague said I should lock it to one specific release. Is that really what's recommended?**

Your colleague is right, at least according to the Zoom plugin, a partner-built Claude plugin for Zoom integrations in Anthropic's knowledge-work-plugins repository. Its iOS Meeting SDK versioning reference lists this as the first of its compatibility practices: "Pin exact SDK package release." Pinning means tying your app to one exact release of the Zoom iOS Meeting SDK package, so that the version changes only when you decide to change it.

The same reference attaches work to each upgrade: re-verifying that category and protocol methods are still available, and re-testing background and audio interruption flows. The package version it observed locally was `v6.7.5.33005`, which shows what a full release identifier looks like.